**Q: Anthropic approved our company to offer EFS, so I figure nothing else stands between us and step 1, whatever product we put it in. Correct?**

Not quite, on two counts. First, approval to offer Enterprise Frontier Safeguards (EFS) to customers isn't blanket permission: some approved companies can't offer it for a promptable offering. If that describes your product, find out whether your approval reaches it before you start.

Second, approval is only one of two prerequisites on Claude Platform. The other is choosing a path, which determines who holds the key and the bucket. That choice must already be made, because connecting the bucket (step 3) and creating the EFS workspace (step 4) both depend on it.